**Which Claude Code skills run without approval**

Some skills in Claude Code, Anthropic's agentic coding tool for the terminal, come with neither additional permissions nor hooks. Approval stopped being required for skills of that kind, and they were allowed directly. The condition attached to this behavior is the absence of both extra permissions and hooks. The release that made the change was Claude Code 2.1.19.